A customer who wants to share a browser view with a support agent has no plugin to add, no extension to enable and nothing else to install. The code involved is JavaScript alone, and it reaches the web page from a CDN. This is how the Zoom Cobrowse SDK is delivered, as described in the get-started guide of the Zoom plugin in the anthropics/knowledge-work-plugins repository.